**`session.updated` and `session.usage` in Claude Managed Agents**

`session.updated` fires when an update to a Claude Managed Agents session changed at least one field, and it carries only the fields that changed. Removing the session's budget, for example, produces an event that carries `budget: null`. `session.usage` has a different job: it is a snapshot of the session's cumulative usage and its tracked list cost, so its figures are running totals for the session.